# How to subscribe to one participant's camera in Zoom RTMS

Zoom RTMS lets an app subscribe to a single participant camera stream at a time. The procedure below follows the RTMS connection reference in the partner-built Zoom Plugin for Claude, kept in Anthropic's knowledge-work-plugins repository. It uses two WebSockets: the signaling socket for control messages and a media socket for the video.

Before starting, make sure the app has not already connected to this stream. RTMS allows one connection per stream ID, and connecting again kicks out the earlier connection, so the reference connects only when `!activeConnections.has(streamId)` is true for its map of open connections.

1. Open a video media socket with `data_opt = VIDEO_SINGLE_INDIVIDUAL_STREAM`.
2. Subscribe to the `PARTICIPANT_VIDEO_ON` and `PARTICIPANT_VIDEO_OFF` events:

```javascript
signalingWs.send(JSON.stringify({
  msg_type: 5, // EVENT_SUBSCRIPTION
  events: [
    { event_type: 8, subscribe: true }, // PARTICIPANT_VIDEO_ON
    { event_type: 9, subscribe: true }  // PARTICIPANT_VIDEO_OFF
  ]
}));
```

3. When one of those events arrives, choose the `user_id` to follow.
4. Send `VIDEO_SUBSCRIPTION_REQ` on the signaling socket:

```javascript
signalingWs.send(JSON.stringify({
  msg_type: 28, // VIDEO_SUBSCRIPTION_REQ
  user_id: selectedUserId,
  subscribe: true,
  timestamp: Date.now()
}));
```

5. Wait for `VIDEO_SUBSCRIPTION_RESP`.
6. Expect replacement: the newest successful subscription takes the place of the participant stream received before it.

**Warning about the numbers.** The values above are those in the plugin's sample code. The reference cautions that the March 2026 changelog did not publish numeric values for the new message types, and it advises using the protocol definitions before hard-coding them.